The Claude Tag API, which changes how Claude behaves in Slack, handles the settings in a request as all or nothing. If it rejects one setting for a channel or a workspace, it stores none of the settings sent in that request. The API is a beta feature and is open only to Claude Enterprise organizations.